**Per-user spend and upstream errors on the apps gateway**

An auto-compact bug on the apps gateway was fixed in Claude Code 2.1.233 by passing along the upstream's own message with 400/413 errors from Claude Platform on AWS, Foundry and Vertex upstreams. That version also gave a proxy sitting behind the gateway a way to attribute spend to individual users, by receiving the signed-in user's identity in headers. This works on Anthropic upstreams and requires opting in to the setting named `forward_user_identity`.